**Is "continue where you left off" enough as the kickoff message for a new context window? I usually avoid micromanaging the model.**

This is a spot where detail helps. When Claude picks up a long task in a fresh context window, be prescriptive about how it begins. Three example instructions:

```text
Call pwd; you can only read and write files in this directory.
Review progress.txt, tests.json, and the git logs.
Manually run through a fundamental integration test before moving on to implementing new features.
```

The first line has Claude find its working directory and limits reads and writes to it. The second points to the saved state: progress notes, structured test status and the commit history. The third puts a basic integration check ahead of any new feature work.